**Q: I only need a baseline score for my Claude app today, but I'll want to try a rewritten prompt next month. If I use `runner-scaffold.mjs` from the claude-api skill, will I be reworking the runner then?**

You shouldn't have to. The scaffold is already shaped for hillclimbing, meaning repeated rounds of changing the app and comparing variants, so adding a `v2` variant later takes one flag and no refactor. These pieces are built in:

- rep-aware filenames with resume
- frozen-pairwise-reference handling
- a read-only `_state.json`
- jittered backoff
- a per-case wall-clock ceiling
- a served-model assertion
- a harness-integrity gate
- a failure sidecar

Keep variant directories named exactly `baseline` or `v<N>`, such as `v1` and `v2`, because the report builder silently ignores any other name.